RingCentral Phone, a Claude marketplace plugin, responds to questions asked in natural language. Its listing gives three examples: "Who called me yesterday?", "Find my texts with Alex," and "Do I have any unread voicemails?". When a user asks something like this in Claude, the plugin can retrieve the relevant information from that user's RingCentral account.